**Regional prefixes and the AWS regions they cover**

A regional prefix in a Claude model ID on Amazon Bedrock (`bedrock-runtime`), such as `us.` or `au.`, names a geography and covers certain AWS regions. The request must be sent to one of those covered regions. A `us.` model ID pairs with a region such as `us-west-2`, and an `au.` model ID (Australia) pairs with a region such as `ap-southeast-2`.

| Model ID prefix | Example AWS region for the request |
|---|---|
| `us.` | `us-west-2` |
| `au.` | `ap-southeast-2` |